Where did this link come from? On Claude Platform, that question is settled before any page is retrieved for Claude. Acceptable answers are limited to a message from the user, output returned by one of your client-side tools, and results of a previous web search or web fetch. The restriction exists for security. An address with no earlier appearance in the conversation can't be fetched, and the web fetch tool (`web_fetch`) signals this with the error code `url_not_in_prior_context`.